**Decision guide: continuing Claude work in other tools**

Work begun in Claude Whiteboards, Claude Sheets, or Claude Data, which Anthropic announced on November 10, 2026, can continue elsewhere. The right route depends on what you have made.

**If you have a board.** Claude Whiteboards (in beta) is a shared board for brainstorming with Claude. While questions remain, drag a box around the part of the board that concerns you and ask Claude about it. After the brainstorm, choose between having Claude turn the board into a doc or deck and having it bring the board into a tool like Lucid, Miro, or Vani by Zoho.

**If you have a spreadsheet.** Claude Sheets (in beta) had only simple spreadsheet functionality at its November 10, 2026 launch, with Anthropic working on more. When you need everything Excel offers, export to .xlsx or CSV, or use Claude for Excel. Continuing in a partner tool is another option, and those tools include Airtable, Asana, monday.com, and Smartsheet.

**If you work with company data.** For Claude Data, the product previously named Claude Dashboards, Anthropic's partners include Amplitude, Mixpanel, Omni, PostHog, Sigma, and ThoughtSpot.

**If you want another tool open inside Claude.** Since November 10, 2026, Claude's interactive connectors can open as full apps, placed beside your conversation or shown in full screen. With tools like Adobe, Atlassian, Box, and Notion, you can do the work yourself or ask Claude to make changes with you.